**My `Stop` hook went silent after I added a filter**

*I put `"if": "Bash(git *)"` on a Claude Code hook for the `Stop` event, assuming the filter would be ignored if it didn't apply. Now the hook never fires. Bug?*

That behavior is expected. The `if` field on a hook handler takes permission rule syntax, for example `"Bash(git *)"` or `"Edit(*.ts)"`, and narrows down when the handler runs. Claude Code evaluates it on six events only: `PreToolUse`, `PostToolUse`, `PostToolUseFailure`, `PermissionRequest`, `PermissionDenied`, and `PreSkillShellCommand`. On any other event, including `Stop`, a handler that sets `if` doesn't run at all.

Remove the field from your `Stop` handler, or move the handler to a supported event:

```json
{
  "hooks": {
    "PostToolUse": [
      {
        "matcher": "Bash",
        "hooks": [
          {
            "type": "command",
            "if": "Bash(git *)",
            "command": "/path/to/check.sh"
          }
        ]
      }
    ]
  }
}
```